# Silent failures in TRES Finance report creation

The tres-report-create skill, part of the TRES Finance plugin for Claude Code, generates report exports by sending GraphQL queries through the tres-mcp MCP server to the TRES backend that the skill calls the BFF. An export is started as a side effect of a query, and this design has a hazard. A request that is only slightly malformed can come back as HTTP `200` with `errors: null` even though no report was created. The skill lists three typical causes: inline literals in place of variables, a renamed variable such as `$ef`, and a missing required parameter.

Because the response cannot be trusted, the skill's Step 1c is mandatory. Immediately after every trigger, and before telling the user that anything succeeded, Claude is to look the report row up by the exact `exportName` it sent:

```graphql
query($name: String, $ordering: String, $limit: Int) {
  report(name: $name, ordering: $ordering, limit: $limit) {
    results { id name status }
  }
}
```

```json
{ "name": "<the exact exportName from Step 1>", "ordering": "-created_at", "limit": 1 }
```

An older report with the same name could satisfy this lookup by mistake. The skill therefore advises a unique `exportName` for each run, for instance one with the date or a timestamp appended.

A returned row means the report exists and polling can begin. An empty `results` list is a silent failure and must not be read as "in progress". In that case Claude is told to confirm that parameters travel as variables, that those variables are named exactly `exportName`, `exportFormat`, `currency`, `outputFormat` and `timestamp_*`, and that their types are correct. It then re-triggers once. If the second attempt also produces no row, it stops and tells the user that the report failed silently and could not be created, rather than looping forever.